**Earlier thinking blocks: retained or stripped by model**

Earlier thinking blocks are the thinking blocks produced earlier in a Claude API conversation. What happens to them depends on the model. Claude Haiku 4.5 strips them. Claude 4.6 and later models, a group that covers Claude Sonnet 4.6, Claude Opus 4.6 and Claude Opus 5.6, keep them in the context and bill them as input. An application that changes from Claude Haiku 4.5 to one of the newer models while adopting adaptive thinking should check this default.